An enablement coordinator has signed three new partners and needs to record their people, get them into the partner portal, and look after the program's quizzes. She checks whether the EULER plugin in the Claude marketplace has tools for that work. Three of its tools concern partner contacts and the portal:

- `list_partner_contacts`
- `create_partner_contact`
- `invite_partners_to_portal`

EULER also lists four tools in two pairs, each a plain name alongside a version ending in `_manage`:

- `flows`
- `flows_manage`
- `quizzes`
- `quizzes_manage`

Together these seven are part of the 24 tools on EULER's listing. The listing shows their names without explaining what a flow contains, so the coordinator can see that contacts, portal invitations, flows and quizzes are each covered by name.